Covered Models is a classification that includes both Claude Fable 5.2 and Claude Mythos 5.2. Each of the two models requires 30-day data retention. They aren't available under legacy zero data retention, abbreviated Legacy ZDR, unless Anthropic expressly authorizes it. The retention requirement and the authorization exception are identical for `claude-fable-5-2` and `claude-mythos-5-2`.